A newspaper's developer is writing a script that prints each desk's roster from the company's Claude Enterprise (claude.ai) organization. It reads members, groups and custom roles and changes nothing. He has two questions: which headers each call needs, and which key can run it.

The Admin API's user management, released in beta for all Claude Enterprise organizations on July 14, 2026, split its header rule by resource. Group and custom-role requests required this header:

```
anthropic-beta: ce-user-management-2026-07-13
```

Member and invite requests took no beta header, so the script adds the header only to its group and custom-role calls.

As for the key, an Admin API key with the `read:org_audit` scope could also call every user-management `GET` endpoint. Because the roster script only reads, a key with that scope covers it.